`enforceAvailableModels` is a managed setting that Claude Code, Anthropic's agentic coding tool, gained in version 2.1.175. Enabling it has two effects on `availableModels`, the allowlist of permitted models. First, the allowlist also applies to the Default model, so a Default that would resolve to a disallowed model falls back to the first allowed model. Second, user settings and project settings can no longer widen an `availableModels` list that was set through managed settings.